A museum's exhibit-planning agent runs on Claude Managed Agents. Its developer created a vault (the Anthropic-managed credential store) and saved an OAuth login for an MCP tool server in it, yet new sessions still can't sign in. She has also sketched a timer that would renew the token every hour.

The missing step is the link between session and vault. A session gets vaulted credentials when the vault's ID is passed at session creation:

```json
{ "vault_ids": ["vlt_..."] }
```

With that field in the session-create request, Anthropic substitutes the secrets at runtime, after a request has left the session's sandbox. Her timer can be dropped as well, because Anthropic refreshes OAuth tokens automatically before they expire. That renewal depends on the `mcp_oauth` credential including a `refresh` block; a credential without one works only until its access token runs out.